**An approval I sent for a tool call in Claude Managed Agents never showed up on the event stream, though my messages always do. Are confirmations not echoed?**

They normally are. The stream echoes back six kinds of user-sent events: `user.message`, `user.interrupt`, `user.tool_confirmation`, `user.tool_result`, `user.custom_tool_result` and `user.define_outcome`.

Two cases produce no echo, and the first may be what you hit:

1. A `user.tool_confirmation` for a call that closed first is not echoed.
2. A `user.interrupt` sent while the session is paused at its budget is accepted and ignored, and it never appears.

If your interface keeps a spinner on the approval button until the echo arrives, give it another way to finish, because in these cases the echo does not come.